A rep at a telehealth scheduling vendor quotes a rival's old pricing to a prospect, taken from a reference sheet nobody has touched in a year. The marketing operations analyst who owns the sheet is asked how often it should be refreshed.

The competitive-brief skill in Anthropic's marketing plugin gives maintenance guidance for a battlecard, its one-page competitor reference for sales and marketing teams. The card should be reviewed and updated quarterly at minimum, and updated immediately after major competitor announcements. It should incorporate win/loss feedback from the sales team. Its owner should also track which objection-handling responses, the prepared replies to prospect pushback, are most effective.

For the analyst, quarterly is the floor rather than the full schedule. A major announcement from the rival triggers an update right away, without waiting for the next review, and the reps' deal feedback feeds each revision.